**Q: All 12 of Anthropic's legal plugins can be deployed as Managed Agents, right?**

No, only a subset. Commercial Legal, Corporate Legal, Litigation Legal and Product Legal are the ones Anthropic also made available as cookbooks that can be deployed as Managed Agents in the Claude Platform for programmatic use. What applies to all 12 practice-area plugins is installation: each can be installed in Claude Cowork or Claude Code with a click. Teams can then layer on their own precedents and playbooks to customize the skills, meaning the reusable instructions that encode a team's standards. A plugin such as Privacy Legal or Law Student can be installed this way but was not on Anthropic's cookbook list.